To rearrange or edit the line keys of a Zoom Phone extension in one batch, a client sends PATCH to `/phone/extension/{extensionId}/line_keys`, the operation called `BatchUpdateLineKeySetting`. Checking the positions and settings uses GET on that identical path, which the Zoom Phone API names `listLineKeySetting`. Removing a single line key setting requires the key's own ID, in a DELETE request to `/phone/extension/{extensionId}/line_keys/{lineKeyId}`, known as `DeleteLineKey`. Because line keys are managed per extension, every one of these requests carries an extension ID.